**Timeline: ABC Legal's move to Claude Managed Agents in 2026**

This sequence follows an Anthropic customer story dated August 17, 2026, about ABC Legal, a U.S.-based legal document delivery company.

**Earlier in 2026.** CTO Brandon Fuller rolled out Claude Enterprise to 1,100 employees. Without being asked, teams in service of process, eFiling, appearance counsel operations, marketing, compliance, finance and more began building automations. Fuller credited the ease of use of connectors and tools.

**The infrastructure decision.** Early agents were scheduled tasks on individual desktops. Fuller wanted them to run unattended, and he wanted a single view of what had been built, what it cost and whether it had run. He deployed Claude Managed Agents, which brought one common deployment structure, shared workspaces, a single audit and billing surface, and always-on agents in the cloud.

**A week on a starter kit.** Fuller built two templates, stored in dedicated git repositories. One serves event-driven agents, which start when something happens, such as a new job arriving or a document coming back from a court. The other serves scheduled agents, which run hourly, daily or weekly.

**The steering committee.** Fifteen people from finance, marketing, operations and development, none of them software developers, cloned the repository and built agents with Claude Code. The aim was to prove that non-developers could build production agents without routing through the dev team. They filled in configuration and a prompt while Managed Agents supplied the runtime, which made this safe.

**Within a week, then a month.** All 15 had working agents within a week and then trained their teams. Roughly 50+ agents were running within a month.

**July 2026.** Fuller's team had tracked 50+ production agents, about 310 employees using Claude daily, and up to ~50% lower cost on human tasks that some agents cover, before heavy optimization.